The task-management skill is part of the productivity plugin, which Anthropic publishes in its GitHub repository anthropics/knowledge-work-plugins. Its file is `productivity/skills/task-management/SKILL.md`. The skill offers simple task management built on one markdown file, `TASKS.md`. That file is shared: Claude can edit it, and so can the user. The productivity plugin is designed primarily for Cowork, Anthropic's agentic desktop application, and it also works in Claude Code.